"Which quality standard is this outline built to meet?" a medical writer asks after her manager hands her a protocol template for an upcoming vaccine study. She needs to know what bar the finished document is aiming for.

The template comes from the clinical-trial-protocol skill, a Claude Code skill in Anthropic's anthropics/healthcare repository, and it states its goal in the preface. It is meant to help investigators write a comprehensive clinical trial protocol that meets the standard outlined in the *International Conference on Harmonisation (ICH) Guidance for Industry, E6 Good Clinical Practice: Consolidated Guidance (ICH-E6)*.

ICH-E6 is therefore the standard that she writes toward. The template's Resources list also links to the FDA's copy, under the title "Guidance for Industry: E6 Good Clinical Practice: Consolidated Guidance", so she can read that guidance alongside her draft.